Having no readable log is one possible reason for a bare `Not found` from Anthropic's Compliance API. The key may be a working Compliance Access Key or Console Admin API key and the 404 still appears, since there is no log that this particular key can read. The message is identical to the one for a request without an accepted credential, so the endpoint matters: this interpretation belongs to the transparency log endpoints.